Enabling only the tools a job actually needs is the recommended approach when configuring Claude for GitHub pull requests and issues. A workflow that requires git commands, for instance, can allow that one pattern:

```yaml
claude_args: |
  --allowedTools "Bash(git:*)"
```

The setting goes in the `claude_args` input. "Be specific with tool permissions" is the third item among the best practices in the FAQ of the Claude Code GitHub Action, anthropics/claude-code-action.